storefront-mcp-server in `anthropics/commerce-agents` has a DNS-rebinding check that affects how it is reached during development. Its README says to use an HTTPS tunnel that does two things: it terminates on loopback, and it rewrites the `Host` header to `127.0.0.1:<port>`, where `<port>` is the port the server listens on. If the header is not rewritten, the check answers with HTTP status 421.